**Reading a teammate's Messages API code, I found `url_sources` on the web fetch tool with only one key filled in. What happens to the keys left out?**

They keep their default, `{"type": "all"}`. The optional `url_sources` parameter narrows where the web fetch tool may get the URLs it fetches, and it has one key per source:

- `user_input`: URLs in user messages
- `client_tool_results`: URLs in results from client-side tools
- `server_tool_results`: URLs from previous web search or web fetch results

So this definition switches off only the third source:

```json
{
  "type": "web_fetch_20250910",
  "name": "web_fetch",
  "url_sources": {
    "server_tool_results": { "type": "none" }
  }
}
```

The parameter works with `web_fetch_20250910`, `web_fetch_20260209`, `web_fetch_20260309`, and `web_fetch_20260318`.